After moving from Texas to Oregon, a high school biology teacher faces a new set of state expectations for his course. He wonders whether a free tool for teachers would be a stripped-down chatbot, and whether its teaching material would apply only to the state he left.

Claude for Teachers, from Anthropic, gives verified US K-12 educators three things. The first is premium Claude capabilities. The second is a library of teaching skills. The third is a link to evidence-based curricula, and those curricula are mapped to standards in all 50 states. That last point settles his worry about the move, because Oregon and Texas are both among the 50. All three parts are free, provided he is verified as a K-12 educator in the US.